Five destinations are available for the model calls of a self-hosted Claude Managed Agents server. The default is `anthropic`. The alternatives are `bedrock` for Amazon Bedrock, `vertex` for Google Cloud's Agent Platform, `foundry` for a Foundry resource, and `gateway` for a model gateway. The choice goes in `inference.provider` in the server's YAML settings file, and the matching environment variable is `CMA_INFERENCE__PROVIDER`.